**A 409 can mean several things. How does my code tell them apart, and what should I give support?**

Errors from the Claude Enterprise Plugins API follow the standard Claude API error shape. Quote the body's `request_id` when contacting support. When one status has several causes that you would handle differently, the error also carries `error.details.error_code`. It adds `error.details.plugin_id` or `error.details.plugin_version_id` when the cause involves one:

```json
{
  "type": "error",
  "error": {
    "type": "invalid_request_error",
    "message": "...",
    "details": {
      "error_code": "plugin_name_taken",
      "plugin_id": "plugin_01Hq3vX8kZcN2mB7pR4tY9wL"
    }
  },
  "request_id": "req_018EeWyXxfu5pfWkrYcMdjWG"
}
```

Branch on `error_code`. In this example, `plugin_id` identifies the plugin that already holds the name.